**Synchronization rules for unscannable plugin files**

Synchronization brings marketplace content into a Claude Enterprise organization's plugin marketplace. When content scanning is on and a plugin has files that the scan cannot check, the result depends on whether the marketplace already holds that plugin:

- **Existing plugin:** the update is skipped if the synchronization finds the problem. The served version, which is the one members get, stays as it was.
- **New plugin:** it is stored, but its scan ends `errored`, and that result withholds it from members.

Marketplace validation in the Plugins API reports no error for such files beforehand.